Sofia's company sells event seating software. When customers plan an event with an AI assistant, the seating arrangement arrives as a long block of text, and they have to leave for a separate website to work with it. She wants to give them something interactive right where they are already chatting.

MCP Apps match that goal. They are interactive apps, built with the Model Context Protocol (MCP), that run inside AI clients. MCP itself is an open-source standard for connecting AI applications to external systems, and developers can build three things with it. MCP servers expose data and tools, MCP clients are applications that connect to those servers, and MCP Apps are the interactive option that runs within the AI client. Because Sofia needs interactivity inside the client, she should build her seating planner as an MCP App.